Why does a team's new Google Cloud project need setup when the company already uses Claude Models on Google Cloud (Anthropic managed) in a different project? The existing Anthropic organization belongs to that first project, and each project has an organization of its own. Setup therefore has to be repeated per project. The repeat begins after step 1, the Marketplace subscription, at step 2: enabling `claude.googleapis.com` and `anthropic-managed-claude.cloudpartnerservices.goog` on the new project. The later steps follow from there.